An engineering manager, Fatima, wants her team to measure the quality of their Claude-powered feature. The team keeps postponing it because they imagine a large testing system that takes months to build.

The Claude Academy course "Building with the Claude API" shows that the core is small. An evaluation (eval) pipeline takes a dataset of test cases, processes each one through Claude, and collects structured results. That simple pipeline is the foundation of most AI evaluation systems and covers the majority of what an eval pipeline does. In the course it amounts to three short Python functions: `run_prompt`, `run_test_case` and `run_eval`.

The complexity arrives in the details: better prompts, sophisticated grading and performance optimizations. Fatima's team can build the basic pipeline first with a placeholder score, then put their effort into grading, which is the major missing piece at that stage.